**Continuing a conversation under another account or organization**

Picking up a Claude Code conversation on an account or organization other than the one it began on has triggered a terminal prompt since December 7, 2026, when version 2.1.339 was released. The user can exit, change login or continue in a copy. That version also brought two ways to stop seeing the "This session belongs to another account" dialog. One is its "don't ask again" choice, and the other, which switches the dialog off, is `CLAUDE_CODE_DISABLE_ACCOUNT_DIALOG=1`.